An IT program manager has been asked to write the goals for his company's first weeks with an AI office agent. His draft lists custom automations for every department, and he suspects it aims too high.

Anthropic's Claude Cowork deployment guide sets a goal for the getting-started phase that it calls modest: move a handful of people from Level 0 to Level 1. Level 0 means asking Claude questions. Level 1 means handing Claude a real folder of work and getting a finished deliverable back.

Skills and plugins are not built in this phase. The job is to find the two or three workflows where a Level 1 win is obvious enough that the people who experience it will want to encode it. His revised goals can therefore name a few people, real folders of work, and two or three workflows to identify.